**Q: I set `mount_as` to `read_only` on my S3 folder in a Bedrock Managed Agents session, so nothing in the sandbox can change those files. Correct?**

Not on its own. For an `s3_mount` resource in a Claude Managed Agents session on Amazon Bedrock (beta), `mount_as` is only the starting mode. Code in the sandbox may be able to mount the folder again in the other mode. It can also call S3 directly, acting as the execution role of the sandbox that `environment_id` names.

To keep a folder read-only, give that sandbox execution role no write access to it. Make sure you change the right role: the sandbox's execution role is not the role in `execution_identity`, which is the IAM role the session runs as.